**Q: If I set a policy for Claude Code in Claude Desktop, can a developer just undo it in their own or their project's settings? And how do I roll it out?**

They can't undo it that way. Managed settings override both project and user settings, and they apply to Claude Code sessions in Desktop. Organizations on Team or Enterprise plans can either put the keys in their managed settings file or push them remotely through the admin console.

A few keys have their own delivery rule. Desktop reads `sshHostCommands` from the managed settings file or MDM policy on the computer and ignores it in server-managed settings. `managedMcpServers` is delivered through Desktop's device management policy or the `desktop` block of a Claude apps gateway policy.